**I'm new to this and trying to work out what I could actually look up with the Fitch Solutions plugin for Claude. Is it only credit ratings?**

Ratings are one of five things it covers. The Claude marketplace listing for the Fitch Solutions plugin says that users can query ratings, financials, key rating drivers, research, and deal insights, and that they can do so directly inside their AI workflows. The content behind the plugin, as the listing describes it, is Fitch Ratings credit research and data, CreditSights intelligence, and BMI country and sector risk analysis, all accessed through one governed MCP connection.